Every question sent to a farm-equipment parts finder, even "what bolt fits this hitch?", carries the full parts catalog into the Claude API request. The developer added it just in case, and input tokens now swell the bill.

The principle that fits is progressive disclosure: send the model what the task needs and let it fetch the rest. Here, that means moving the large catalog behind a tool or skill so that Claude retrieves sections on demand.

Each technique under this principle has conditions for skipping it. The catalog should stay in the prompt if most calls consult most of it anyway, because a document in the cached prefix is cheap. It should also stay if the project's eval shows misses on cases that hinge on rules Claude must now go looking for. The developer checks both conditions before moving anything.